Diego is trimming a shared HTTP helper that his retail company uses to manage its Claude Enterprise Plugins. The helper sends two Anthropic headers on every delete, and he wants to know which one he can drop.

On the Plugins API's Delete Plugin endpoint, `DELETE /v1/organizations/plugins/{plugin_id}`, the header `anthropic-beta: ce-plugins-2026-09-01` is accepted but not required. Diego may keep it or remove it. If he removes it, the request must send `anthropic-version`, so he cannot strip both. This call omits the beta header and supplies the version:

```bash
curl https://api.anthropic.com/v1/organizations/plugins/$PLUGIN_ID \
    -X DELETE \
    -H 'anthropic-version: 2026-10-21' \
    -H "Authorization: Bearer $ANTHROPIC_API_KEY"
```

The key in `ANTHROPIC_API_KEY` must be an Admin API key with the `write:plugins` scope.